Cached tool definitions can survive a change that wipes out Claude's cached system prompt and messages. In prompt caching, which orders its levels as `tools`, `system`, `messages`, three request changes produce this pattern. Two of them alter the system prompt: turning citations on or off, and turning web search on or off. The third is the speed setting, meaning a move from standard speed to `speed: "fast"` or back.